**Configuration keys in Claude Desktop on 3P: how they reach Code sessions**

Configuration keys set for Claude Desktop on 3P (third-party) carry over to Code sessions, which run the app's embedded Claude Code engine. The app hands each key to a session by one of two routes. Some keys are always applied, meaning they go directly to the Claude Code process. The rest arrive as managed policy. `inferenceModels` and `managedMcpServers` are examples of always-applied keys, while an argument-scoped rule such as `Bash(curl *)` inside `builtinToolPolicy` is delivered as managed policy.